Whether an organization can run into conflicting provisioning and login emails with Ping Identity depends on whether it uses SCIM provisioning with Claude. Admins on a Team plan can rule the problem out, since SCIM provisioning is not available on that plan. Admins of an Enterprise plan or a Console organization that provisions through SCIM with PingOne or PingFederate are the ones exposed to the SSO/SCIM email mismatch, in which different email values block access.